**Q: We're deploying the Claude add-ins for Microsoft 365 through our own cloud provider. Can one manifest cover Outlook along with Excel, PowerPoint, and Word?**

No, Claude for Outlook needs its own manifest file. Microsoft uses a different add-in schema for mail applications, so the Outlook manifest can't be combined with the one for Excel, PowerPoint, and Word. Tell the setup wizard, which generates your deployment manifests, that you are deploying to Outlook. It then produces `manifest-outlook.xml` alongside `manifest.xml`. In the Microsoft 365 Admin Center, upload each of the two files as its own custom app.